The `anthropic` Python SDK for the Claude API has two versions worth reading in any project: the installed one and the declared one. This command prints the installed version when a project environment is available:

```bash
python -c "import anthropic; print(anthropic.__version__)"
```

The declared requirement is the `anthropic` entry in a manifest or lockfile, such as `pyproject.toml`, `requirements*.txt`, `setup.py`/`setup.cfg`, `Pipfile`, `uv.lock` or `poetry.lock`.